A phone number, a phishing kit or a dedicated server can be unique to one threat actor, which makes each a lead to related sites and infrastructure. Following such leads comes after a look at the suspicious site that is more thorough than a standard scan and shows what the site really does. Confirmed findings are stored in the Doppel Threat Graph, a map of attacker infrastructure that gives later investigations a head start. Anthropic's case study assigns this work to Doppel's investigation agent.